`https://api.anthropic.com/v1/organizations/` is the base path shared by every endpoint of the Claude Admin API. There is a single set of endpoints beneath it, and it serves two kinds of organization: Claude Console (Claude Platform) and Claude Enterprise (claude.ai). Each kind authenticates with its own type of Admin API key, and each has access to a different subset of the endpoints. Groups, for instance, are open to Claude Enterprise only, and workspaces are open to Claude Console only.